The buyer at a small garden center has three products due from one vendor, and each line looks too small to meet the vendor's minimum. His instinct is to inflate one of them.

The velocity-and-reorder reference of the inventory-planner skill, part of Anthropic's small-business plugin, treats this as a misreading. A minimum order quantity (MOQ) is almost always a floor on the whole vendor order, not on each line. Vendors set a minimum dollar or unit amount per shipment.

The first step is therefore to add up the whole order and check that total against the minimum. Three items that each fall short may clear it together, in which case nothing needs to change. The reference also warns that splitting one line to hit a shipment minimum orders stock nobody needs.